The stop reason `schema_enforcement_failed` marks the rare response that doesn't match your schema, and it applies on models later than Claude 5.5. When the Claude SDK tool runner (beta), the helper that loops over tool calls automatically, meets this stop reason, it exits the loop. The exception is a turn in which your code changes the messages. A JSON output format adds another possibility: the runner can raise a parse error instead.